**Local resources that desktop extensions can reach**

Desktop extensions are installable packages that run Model Context Protocol (MCP) servers locally for Claude Desktop. The local resources they can reach include:

- the filesystem, accessed directly for code editing and Git operations
- locally installed tools like Docker, IDEs and databases
- desktop applications, controlled via local APIs
- hardware, integrated for specialized workflows

Remote connectors cannot reach these local resources.